Wei runs engineering for a travel start-up whose infrastructure sits in a Google Cloud project. He wants his booking assistant to pass travellers' questions to an agent conversation through Google and needs the full address.

The beta Claude Managed Agents Send Events endpoint is offered on Google Cloud (Anthropic managed), where a POST delivers events such as user messages to a session at:

```
https://claude.googleapis.com/v1/projects/$ANTHROPIC_GOOGLE_CLOUD_PROJECT/locations/global/workspaces/$ANTHROPIC_GOOGLE_CLOUD_WORKSPACE_ID/invoke/v1/sessions/$SESSION_ID/events
```

Three values fill the path: the Google Cloud project, the workspace ID and the session ID. The location segment in this example is `global`. After `/invoke` comes the familiar `/v1/sessions/{session_id}/events` route from the Claude API. Because the workspace appears in the path, this example sends no `anthropic-workspace-id` header, unlike the Claude Platform on AWS example, which identifies the workspace that way.